**Design note: review and agent setup in an AI-native SDLC**

*Context.* "The AI-native SDLC playbook," a Claude Academy course, is aimed at large enterprises and especially at regulated ones. Such organizations face two limits in their software development lifecycle (SDLC) at the same time: the review queue must not be allowed to grow, and under-reviewed code must not ship. This note records three of the playbook's design choices.

*Choice 1: Claude reviews all pull requests.* Every pull request gets a review from Claude. Human review does not disappear, because people continue to review some code by hand. The course explains which code stays with human reviewers.

*Choice 2: institutional knowledge has three possible homes.* A piece of what the organization knows can go into the CLAUDE.md file, into a skill, or into a hook. The course teaches how to choose among the three for each piece of knowledge.

*Choice 3: setup changes trigger evals.* Evals, short for evaluations, run again whenever the agent's setup changes. A change in setup, and not only a change in application code, is therefore an event that the process responds to.

*Assumption.* These choices reach beyond the act of coding. The playbook's plays, its individual practices, take for granted that the reader can alter how the organization plans, reviews, tests, and deploys. A reader who controls only how code is written lacks the authority that the plays assume.